An engineering manager asks Luis whether the team's code-review plugin helps at all. He has been pasting the same prompt into two Claude Code sessions, one with the plugin and one without, and comparing by eye.

`claude plugin eval` (Claude Code v2.1.269 or later) makes that comparison by default. When a plugin is under test, each case normally runs in two arms. The with-arm is the set of runs with the plugin loaded, and the without-arm is the same number of runs without it. From the plugin root, Luis runs:

```bash
claude plugin eval .
```

The summary and report show both scores and `Δ`, which is the with-arm score minus the without-arm score. Some cases run only the with-arm and get no `Δ`, for example every case when `--ablation none` is passed.